New project is the button that starts the creation of a project in Claude, a place for reusable files and instructions that each chat started there will use. Open Projects, click New project, give the project a name, and click Create project. One setting needs attention before that last click: if you see a Project coordinator switch, make sure it is off, so that you can share the project with your team.